**Q: Why did Anthropic's CI team put an AI agent on call at all, and what changed for the engineer who built it?**

Sachin Malhotra, the Anthropic CI engineer who built the agent on Claude Tag, argued in his August 18, 2026 article that "the only way to keep up with agentic coding is agentic CI." He said Claude had absorbed the tedious parts of his job, the after-hours disruptions and the incident communications. That freed him to focus on medium- and long-term architectural changes, the work he sees as making the real difference to system reliability.